**Q: Claude's memory in Claude Desktop on third-party (3P): database or readable files?**

Readable files. Memory is stored on the device in `local-agent-mode-sessions/.../memory/`, within the application-data directory. On macOS that directory is `~/Library/Application Support/Claude-3p/`, on Linux it is `~/.config/Claude-3p/`, and on Windows it is normally `%LOCALAPPDATA%\Claude-3p\`.

The memory folder has two parts. One is `CLAUDE.md`, an instructions file. The other is a nested subdirectory, also named `memory/`, that contains Markdown notes Claude writes about the user's preferences, projects, and feedback. Notes that belong to one project have a separate location, `local-agent-mode-sessions/.../spaces/<projectId>/memory/`.